The Foundry client in Anthropic's SDKs takes its endpoint for Claude in Microsoft Foundry from one of two parameters, never both. Pass `resource`, also readable from `ANTHROPIC_FOUNDRY_RESOURCE`, and the SDK builds `https://{resource}.services.ai.azure.com/anthropic/`. Pass `base_url` and you supply the full URL yourself. `ANTHROPIC_FOUNDRY_BASE_URL` can stand in for the resource name in every SDK except C#. In Python, the resource form looks like this:

```python
import os
from anthropic import AnthropicFoundry

client = AnthropicFoundry(
    api_key=os.environ.get("ANTHROPIC_FOUNDRY_API_KEY"),
    resource="example-resource",
)
```